**Keeping automated Claude Code workflows affordable**

Spending on Claude Code can be both watched and capped. For visibility, the Claude Console shows usage on its dashboard and breaks out spend for each API key. For limits, there are rate limits, plus Workspaces when separate user groups need their own finer-grained spend limits. Model choice is the remaining lever: an automated job like a security review costs less after moving from Opus to Sonnet, which is done with `claude --model <alias|name>`.